**Q: How does Claude know an incident it handled in Slack is really over? And does the lesson get saved anywhere?**

It checks the metric. When Claude handles an incident through Claude Tag (public beta, currently available in Slack), it uses its MCP access to verify that the metric is back at baseline, its normal level, and then confirms this in the thread.

The lesson is saved as well. Claude writes the post-mortem to a version-controlled lessons file, and future investigations can read that file. The AI-native SDLC playbook covers both steps under Stage 6 (Maintain), where it contrasts them with traditional maintenance, in which post-mortem actions may never reach the codebase if another fire starts first.